Entering "ACME SUPPLY #4412" as a new vendor does two kinds of damage: it splits the vendor history that lets later bills be coded automatically, and it throws off the AP (accounts payable) aging report. To avoid a fresh record for each branch number or formatting variant, Claude is told to look for a fuzzy match among existing vendors, propose it, and wait for the owner's confirmation that the vendor is new before adding one. The rule appears in the ap-processor skill of Anthropic's Small Business plugin.